Fuller briefs for a first-year student, rules only for a third-year student: that is how brief depth shifts with stage of law school in one of Anthropic's study tools. The fuller version applies when the 1L is still learning to read cases, and the rules-only version applies when the 3L is preparing for the bar. Claude receives this guidance from the `/case-brief` skill, found in the law-student plugin of the claude-for-legal GitHub repository.